`AnthropicClient` and `AnthropicClientAsync` are exposed by the `anthropic-java-core` artifact of the Anthropic Java SDK, together with their implementation classes. None of them is tied to a particular HTTP library, so all of them can work with any HTTP client. The similarly named `AnthropicOkHttpClient` and `AnthropicOkHttpClientAsync` live elsewhere: they are exposed by `anthropic-java-client-okhttp`, the artifact that depends on OkHttp. Both kinds of class often appear in one statement:

```java
import com.anthropic.client.AnthropicClient;
import com.anthropic.client.okhttp.AnthropicOkHttpClient;

AnthropicClient client = AnthropicOkHttpClient.builder()
    .fromEnv()
    .build();
```